**An unfamiliar name in a failed install log**

Hannah maintains a setup script that installs several Claude Code add-ons on new laptops. One run fails, and the log complains about a plugin name she has never seen, which looks like a random folder.

The script uses `claude plugin install`. When a plugin's manifest, the file `.claude-plugin/plugin.json`, is corrupt or invalid, that command exits with code 1 and reports the problem under this prefix:

```text
Failed to install plugin "<name>@<marketplace>":
```

The line `Plugin <name> has a corrupt manifest file` or `has an invalid manifest file` can carry a temporary directory name in the shell. The plugin's real name is the one in the `Failed to install plugin` prefix, beside its marketplace, the catalog it comes from. Hannah reads the name from there, and her script can treat exit code 1 as a failed install.